Adding a message to a mailbox, saving a draft and making a label in Zoom Mail are all POST requests, sent to `/emails/mailboxes/{email}/messages`, `/emails/mailboxes/{email}/drafts` and `/emails/mailboxes/{email}/labels` respectively. Looking up the mailbox profile is a GET on `/emails/mailboxes/me/profile`, whose JSON carries an `email` value. Together with the send endpoint, these are the key endpoints of the Zoom Mail REST API. The Zoom plugin for Claude's reference reads the profile this way:

```javascript
const profile = await fetch(
  'https://api.zoom.us/v2/emails/mailboxes/me/profile',
  {
    headers: { 'Authorization': `Bearer ${accessToken}` }
  }
).then(r => r.json());

console.log('Email:', profile.email);
```